**Q: Our gateway logs show the same `jti` on several requests from Claude Tag, mixed in with new ones. Should each request have its own token?**

No, what you see is expected. With federated agent access, Claude reuses an identity token for a session's requests to the same gateway for about five minutes, which is half the token's 10-minute lifetime, or until the gateway answers 401 to that token. This is current behavior and may change.

A busy session can also use many tokens at the same time. As a result, a gateway sees both repeated and new `jti` values, and a rule that treats every repeated `jti` as invalid would reject requests that reuse a token normally.